**New to this: I want to run Terraform from my laptop against the Claude API. Do I just create an API key?**

Sign in instead. At a terminal, the preferred credential for the Anthropic Terraform provider (`anthropics/anthropic`, in beta) on the Claude API is a login made with the `ant` command-line tool:

```bash
ant auth login
```

The order of preference depends on where Terraform runs. A person at a terminal uses `ant auth login`, and a pipeline uses a Workload Identity Federation profile selected with `ANTHROPIC_PROFILE`. An API key comes last, reserved for when neither of those two works. If you do end up with a key, keep it out of the `provider "anthropic"` block, because a saved plan would hold it.